**Which files should I diff when upgrading the Zoom Meeting SDK React Native wrapper?**

Three files. The upgrade checklist in the Zoom plugin, a partner-built Claude plugin in Anthropic's knowledge-work-plugins repository, opens with these comparisons between versions:

1. In `src/native/ZoomSDK.ts`, compare the API types.
2. In Android's `RNZoomSDKModule.java`, compare the option mapping.
3. In iOS's `RNZoomSDK.m`, compare the auth/join/start implementations.

These are the first three of the checklist's five steps. The remaining two are re-running smoke tests and re-validating the Android and iOS setup requirements from the docs.